**Troubleshooting: Claude Opus 5 output needs more than 128K tokens**

**Symptom.** A job on Claude Opus 5 (`claude-opus-5`) must generate about 250,000 tokens in one response. The prompt fits easily in the 1M-token context window, yet the response is too long for the synchronous Messages API.

**Cause.** The context window and the maximum output are separate limits. Claude Opus 5 reads text and images within a window of 1M tokens, but a synchronous Messages API response is limited to 128K tokens of text.

**Fix.** Submit the request through the Message Batches API and send the `output-300k-2026-03-24` beta header. With that combination, Claude Opus 5 supports up to 300k output tokens. The higher limit is a beta feature and depends on both conditions: the batch route and the header.

**Check the model.** The header enables up to 300k output tokens on the Message Batches API for these models:

- Claude Opus 5.5, Claude Opus 5, Claude Opus 4.8, Claude Opus 4.7 and Claude Opus 4.6
- Claude Sonnet 5.5, Claude Sonnet 5 and Claude Sonnet 4.6
- Claude Haiku 5.5

**Effect on cost.** Moving the job to a batch also lowers its price. The base rates for Claude Opus 5 are $5 per million input tokens and $25 per million output tokens, and Batch API requests receive a 50% discount on both. That works out to $2.50 for input and $12.50 for output per million tokens, so 250,000 output tokens cost $3.125 in a batch.

**If the job is still too large.** A response longer than 300k tokens exceeds the batch limit too, so the work has to be divided among several requests.